Marta, a data engineer with a sore wrist, wants to describe a long refactor to Claude Code without typing three paragraphs into the terminal. She has been dictating into a notes app and pasting the result over.

Claude Code has voice dictation in its prompt input, triggered by the `Space` key. The feature has to be enabled first, since the shortcut depends on voice dictation being on. After that, Marta holds `Space` down to record. Keeping a key pressed through a long explanation is hard on her wrist, so she can switch to tap-to-toggle, where tapping `Space` replaces holding it:

```
/voice tap
```

The dictation key is rebindable, so she can assign a different key if `Space` doesn't suit her.